**Can a plugin's version label identify a build in Claude Enterprise?**

Not reliably. Two uploads may declare the same `version`, and the Claude Enterprise Plugins API refuses no upload over that string. The label it returns may also be `null`: `"latest"` produces that because it begins with no digit, as do strings beyond 64 characters, strings with anything outside ASCII letters, digits, `.`, `+`, and `-`, and versions that were not recorded. Even valid labels are altered, since `"v1.4.0"` comes back as `"1.4.0"` after a single leading `v` or `V` is dropped. This non-unique label is `manifest_version`.